**Why the practice opponent's arguments fit your position**

Opposing arguments that respond to the exact stance a person has taken cannot come from a script written in advance. They have to be produced at the moment they are needed. A debate tool built by Claude achieves this by running Claude within the tool during the practice session, once the user has allowed it. Tools of this kind are known as artifacts that use Claude.